# Decision guide: can your organization use the self-hosted Agent Proxy?

The self-hosted Agent Proxy lets Claude Code sessions on self-hosted runners call your internal APIs with credentials that the proxy adds, so the sessions aren't given those credentials. It is in public beta and needs Claude Tag set up. Work through these questions before adopting it.

**Does your organization have restricted compliance settings?** If HIPAA is enabled, if you use customer-managed encryption keys (CMEK), or if you have FERPA settings, the proxy isn't available. Claude for Teachers organizations have FERPA settings, so they are excluded. When compliance settings block the proxy, requests fail with a 403 or a 503, and the next step is to contact your Anthropic account team.

**Are you counting on an agreement to cover the proxy?** Zero Data Retention, BAA, and CMEK agreements don't extend to it. The availability limits of self-hosted environments also apply, including those for Zero Data Retention.

**Which Claude Tag credential types do your services depend on?** Two types are unusable through the proxy: federated connections and **Body parameter** credentials. A service that relies on either one won't get that credential by this route.

**How do sessions work with repositories?** Git over SSH doesn't work through the proxy, and neither does GitHub's GraphQL API. The remaining git and GitHub access isn't automatic and needs setup.

The compliance settings in the first question rule the proxy out for the whole organization. The credential and git limits affect particular workflows, so check each workflow that you plan to move behind the proxy.